**Q: Is there an Anthropic tutorial for getting Claude to produce spreadsheets and slide decks through the API?**

Yes. The Claude Skills Cookbook sits in the `skills/` folder of Anthropic's GitHub repository anthropics/claude-cookbooks. It is a guide to using Claude's Skills feature for three kinds of work: document generation, data analysis and business automation. Skills are packages of instructions, executable code and resources that give Claude specialized capabilities for specific tasks. The cookbook approaches them from two sides. It demonstrates Claude's built-in skills for creating Excel, PowerPoint and PDF files, and it also shows how to build custom skills for specialized workflows that you define yourself.